**A code reviewer flagged the extra retry logic around my Claude API calls as an anti-pattern. The agent has long builds running through async tools. Who's right?**

The reviewer has the general rule right: a retry loop around the Anthropic SDK is normally discouraged. An async tool loop on the Messages API is an exception when its running work has to outlast the SDK's own retries. In Anthropic's sample Python loop, a request that fails for good ends the loop and stops the running work. To keep your builds alive, catch overload and connection errors and send the request again while calls are running. Put a delay between attempts and a limit on them. If your code does that, it fits the exception.